Opinions split at a translation bureau: some translators like Claude recalling earlier jobs, while others want each conversation to start clean. The administrator of their Claude Desktop on third-party (3P) deployment would rather not decide for everyone.

She lists none of `mcp__session_info__list_sessions`, `mcp__session_info__read_transcript`, and `mcp__session_info__conversation_search` in `disabledBuiltinTools`. In Claude Desktop 19.56994.0 or later, each translator can then open **Settings > Your Claude** and turn off **Search and reference chats**. That stops both the search and the list of tasks, Claude's two ways of reading other sessions, in that person's own chats and tasks.

The toggle has gaps. In 20.12914.0 or later, Claude in a thread can still read its project chat (the chat that starts a project's threads) and that chat's other threads. In 20.3155.0 or later, Claude can still open and change other sessions' live artifacts, designs, and slide decks in a chat.